**Unlock the keychain before logging in again on macOS**

On a Mac, a locked login keychain can keep Claude Code from storing a claude.ai login, which leaves the sign-in unfinished. Unlocking that keychain is the first step, followed by another run of the `/login` command. Users on platforms other than macOS have no keychain step and only need to repeat `/login`. These are the recovery steps for the Claude Code error that starts with `Couldn't save your login`.